**Decision guide: approval settings before Claude in Chrome removes Google Drive files**

Claude in Chrome, the browser extension, can clear duplicate files out of Google Drive. How closely you supervise that work depends on a few choices.

*Which mode should the chat be in?* A new chat often begins in Auto mode, in which Claude may act without asking you. If you want more control, switch to "Manual", which some menus label "Manually approve".

*How broad should an approval be?* In Manual mode, choose "Allow once" and avoid allowing the whole site. This narrows the permission, but a single approval can still cover several steps, so it does not amount to a confirmation for every file.

*What if you have the classic side panel?* The labels differ there. Select "Ask before acting" and not "Act without asking". Claude presents a plan, and you should read it before you approve it.

*When is the right moment to review the files?* Review them before you ask for removal. If your first prompt told Claude to flag anything that it thinks you should delete, go through that list and confirm which version of each duplicate stays. After you give the instruction to remove duplicates, Claude may not come back to you about individual files.

*Who performs the final deletion?* Keep that step for yourself. Tell Claude to move the files to the trash, and empty the trash on your own.

For a set of four Resume.pdf versions spread across folders, this means checking the list, using Manual mode with "Allow once" or "Ask before acting", and asking for a move to the trash.